**Questions and answers: checking the numbers on the Operations Command Center**

*What is the Operations Command Center?*
It is the dashboard generated by morning-plant-pulse, a skill in Anthropic's Claude for Manufacturing plugin.

*Does the page query the database when someone opens it?*
No. All numbers are computed in code while the skill runs and are written into the HTML. Because the page is static, it works for anyone who receives it, and the figures block covers every number it displays.

*Where do the trend values come from?*
They come from the stored `pulse_days` records and never from an earlier page. Each series spans the last 14 and the last 30 production days. OEE (overall equipment effectiveness) is plotted with availability, performance and quality as separate lines. Output against plan gets one series per unit of measure, with no summing across units. Downtime minutes count ranked records only.

*How are the charts made?*
Code builds them as inline SVG with the numbers baked in. Three house tokens set the colours: `--accent` marks the measured series, `--line` draws gridlines and `--warn` marks a partial day.

*Why is there a table beneath every chart?*
A chart cannot be checked against the figures block, and a table can. The table therefore lists the same values that the chart plots.

*Is the footer's number checkable too?*
Yes. The footer has this form:

```
Generated by morning-plant-pulse — Manufacturing · <N> production days stored
```

The count of stored days is printed from the `query` and sits in the figures block alongside the rest.